**Q: What's the recommended logging setup for an MCP server written in Rust? I'd like something more structured than print macros.**

For a Rust Model Context Protocol (MCP) server, the recommendation has two parts. First, choose a logging library that writes to stderr or to files; `tracing` and `log` are the examples given for Rust. Second, configure that framework so its output stays off stdout.

The second part matters most for STDIO-based servers, since anything written to standard output there corrupts the JSON-RPC messages and breaks the server. Adding a library is therefore not the whole job, and you should confirm where its output goes. HTTP-based MCP servers are the exception, because standard output logging doesn't interfere with HTTP responses.